**I assumed Claude Code theme mods stack, with one for colors and one for bubbles. Why did my message style vanish in the Desktop app after I added a second mod?**

They don't stack. Each `$.theme.set` call replaces the whole theme. The message style, meaning the `style` object that sets bubbles and fonts in the Desktop app's Code tab, disappears if any mod in the session calls `$.theme.set` without that `style`. A call to `$.theme.clear()` from any mod removes it too.

In your own mod, pass every part of the theme in one call, with `theme` holding your colors:

```javascript
await $.theme.set({ colors: theme, style })
```

Then turn off any other mod that sets a theme. A call that includes `style` needs Claude Code v2.1.329 or later in the Code tab.